Decision-critical work calls for volume, and one Claude marketplace listing claims to supply that volume together with institutional-grade quality. The company behind the listing says the offering is powered by former investment analysts who form an in-house team. That company is Guidepoint, and the description is its own account of the expert-knowledge plugin it offers for Claude.